**To save a machine, can I put the Agent Proxy on one of my runner VMs and let it take whatever IP it gets?**

No on both counts. Claude Code's self-hosted Agent Proxy (public beta) should run alone on its VM, apart from your runners and the sessions they run.

It also needs a fixed address for runners to connect to. The runners' egress rule, which limits where they can send outbound traffic, names that address, and so do their hosts entries. If the address moved, both would point to the wrong place. While you prepare the VM, restrict SSH so that it's allowed only from the network you connect from as the administrator.